**Q: We set `sessionRetentionHold` a while ago so that a few users' sessions are kept under a legal hold. That still protects them from automatic deletion in Claude Desktop on third-party (3P), right?**

No, it doesn't. Claude Desktop stopped reading the `sessionRetentionHold` key on December 17, 2026. Having the key in your configuration no longer keeps anything: Claude Desktop on 3P deletes the idle sessions of the users that the key covered, under the retention periods that are set for those users.

Deleted sessions can't be recovered, so treat this as urgent. If your deployment still relies on `sessionRetentionHold` to keep some users' sessions, replace it now.